**Q: I sprinkled `print()` calls through `bedrock_entrypoint.py` in the Long-Horizon Coding Agent Demo, and nothing shows up in CloudWatch. Where did my output go?**

A: CloudWatch never captured it. The archived demo's ONBOARDING.md guide warns that `print()` output is not captured when running in AWS Bedrock AgentCore. Only output from Python's `logging` module gets there, via OTEL (OpenTelemetry) auto-instrumentation. `bedrock_entrypoint.py` is set up this way:

```python
logging.basicConfig(level=logging.INFO, format='%(asctime)s [%(name)s] %(levelname)s %(message)s')
logger = logging.getLogger("agent.entrypoint")
# Use: logger.info("...") NOT print("...")
```

Replace your calls with `logger.info(...)`. The logger name `agent.entrypoint` appears in CloudWatch events, and the guide's monitoring command uses it to filter the relevant log entries.